**Why a first draft passes without any revision**

When a grading agent signs off on nearly every first draft, the likely cause is loose wording in its instructions. Asking it merely to check that a brief covers demand charges lets it agree without opening a single source. Asking it to find that part of the brief and confirm a $/kW figure or a % of operating cost forces proof. In Claude Managed Agents (beta), approving everything is the default failure mode of the Outcomes grader, and the one lever for fixing it is the rubric.